**`"oauth": true` in a `managedMcpServers` entry**

In an MDM or bootstrap configuration for Claude Desktop, this key on a `managedMcpServers` entry turns on automatic registration:

```json
"oauth": true
```

Claude Desktop then creates its own public OAuth client through dynamic client registration and lists a single redirect URI for it, normally `http://127.0.0.1:53280/callback`. The key can also apply implicitly. An `http` or `sse` entry that has no `oauth` key, no `headersHelper` and no `Authorization` header is handled as though `"oauth": true` were set, provided that its server asks for authentication.